A first eval of a Claude-powered app, built with `/claude-api build-eval`, measures only the unchanged baseline, so its report requires no change notes or diffs. Two outputs from the runner script are enough: the per-case results and the per-case transcripts. That same pair is required again for each later variant directory, such as `v1` or `v2`. The report builder finds them as `results.jsonl` and `traces/<id>_rep<k>.json`.